**An engineer writing test cases asks:** "For Claude Managed Agents (beta), which thread states should I cover when testing `user.interrupt`, and what should each assertion expect?"

**Expert reply:** The result follows the state of the target:

- A child thread blocked on `requires_action` gets every pending tool call closed with an error tool result.
- A thread idle with `end_turn` or `budget_reached` doesn't change; the interrupt is a no-op.
- Naming a terminated thread returns a 400.

Two cases fall outside that list. Threads of a dynamic workflow run follow the separate interrupt rules for workflows. And a session on a self-hosted environment that sits `idle` because its worker failed the claimed work item has that work re-queued by the interrupt.